**Q: Brand new here. Is Cowork a separate place I have to navigate to? And how do I get back to normal chatting afterward?**

On desktop, web and mobile, Claude Cowork and chat share one home, so you begin both from the same message box. To hand Claude a multi-step task, select "Cowork" in the message box and describe what you want done. When you want a regular conversation again, select "Chat" in that same box.

Two cases look different. In the Claude in Chrome side panel, opening the panel starts a Cowork session directly. And if your message box doesn't show "Chat" and "Cowork" options at all, you have the new Claude experience, which combines the two. Cowork requires a paid Claude plan.